**Dx Winforms: an overview of the DevExpress plugin for Claude**

Dx Winforms is a plugin listed in the Claude marketplace and made by DevExpress. The marketplace files it under two categories, Engineering and Code, and gives it the Verified developer tier. That tier means the plugin comes from a developer whose identity Anthropic has verified.

The plugin is a collection of skills for DevExpress WinForms, and its stated coverage runs across fourteen areas: Data Grid, Tree List, Pivot Grid, Property Grid, Charts, Scheduler, AI Chat, Data Editors, Loading Indicators, Layout Management, Ribbon and Bars, Accordion, Tab Control and the MVVM Framework. Alongside the skills, the plugin ships a component called Dxdocs, which connects to api.devexpress.com.

Individual skills in Dx Winforms are named with the prefix devexpress-winforms- followed by the area they address. One example is devexpress-winforms-accordion, which DevExpress describes as an expert skill for the AccordionControl. That control's full type name is DevExpress.XtraBars.Navigation.AccordionControl, and it comes from the DevExpress.Win.Navigation NuGet package. The skill covers, among other things, creating accordion menus and populating them with items.

A developer who meets the name Dx Winforms in the Claude marketplace can therefore read it as DevExpress's own set of WinForms skills, published under a verified developer identity, with a connection to api.devexpress.com supplied by Dxdocs.